# Questions and Answers: Claude in Mid-2024

The answers here reflect the evaluation set of the Claude Cookbook guide "Retrieval augmented generation", published July 2, 2024. They record products and recommendations as they stood at that time.

**When did Anthropic introduce the Prompt Generator, and what was it for?**
It was introduced on May 10, 2024. Its purpose was to help users create high-quality prompts tailored to specific tasks.

**What became available on June 20, 2024?**
Two things shared that date: the Claude 3.5 Sonnet model and the Artifacts feature. The Prompt Generator had arrived the month before.

**Did Artifacts come out before Claude 3.5 Sonnet?**
No. June 20, 2024 is the availability date for each of them.

**Where was a newcomer sent to learn prompt engineering with Claude?**
Two tutorials were recommended. The GitHub prompting tutorial was filled with examples, and the Google Sheets prompting tutorial was the lighter-weight version.

**How did Claude 3 Opus and Claude 3 Sonnet differ when a tool call lacked information?**
A tool call is a request from the model to run a tool, and it needs input values. When some of that information was absent, asking for clarification was the more likely move for Claude 3 Opus. Claude 3 Sonnet leaned toward working out or supplying the missing information by itself.

**Does that comparison apply to Claude 3.5 Sonnet?**
It names only Claude 3 Opus and Claude 3 Sonnet, both older Claude 3 models, so it should not be read as a description of any other model.